A logistics company runs three Claude Managed Agents agents on Amazon Bedrock: one for routing questions, one for invoices and one for driver messages. Kwame, a platform engineer, wants the revision history of the invoice agent alone and wonders which filter selects it.

He doesn't need a query filter. In the beta List Agent Versions endpoint for Amazon Bedrock, the agent is chosen in the URL path. The endpoint has one path parameter, `agent_id`, a string holding the ID of the agent whose versions are listed. For an agent with the ID `agent_011CZkYpogX7uDKUyvBTophP`, the request is:

```
GET /anthropic/v1/agents/agent_011CZkYpogX7uDKUyvBTophP/versions
```

Kwame substitutes the invoice agent's ID, not its display name. The query parameters, `limit` and `page`, deal only with paging through the results.